A freelance copywriter on the Claude Pro plan uploaded his client's style rules to Claude, labelled them "helps with writing," and now finds that Claude often ignores them. What he uploaded is a custom skill, a workflow he teaches Claude himself, and the vague label is a probable cause. Every custom skill has a description, and that text tells Claude when to invoke the skill. Anthropic's best practice is to make it clear and specific. He could replace "helps with writing" with wording such as "Use when drafting or editing product pages and email newsletters for the bakery client," which states plainly when the skill applies. He should also confirm that the skill is toggled on in Customize > Skills and that code execution, which skills require, is enabled in Settings > Capabilities.